**Q: Our first-party Claude API organization has zero data retention. Can one team try Claude Fable 5 without dropping ZDR for everyone?**

Yes. Claude Fable 5 is a Covered Model that requires 30-day retention, so enable standard retention in a dedicated workspace under Workspace > Manage > Privacy Controls. Your other workspaces keep zero data retention (ZDR). The second option is broader: contact your Anthropic account team to remove ZDR from the first-party (1P) API organization entirely. Both options reach Covered Models outside Anthropic's Business Associate Agreement (BAA). If your organization has signed one, these configurations aren't covered by it, so don't submit protected health information (PHI) through them.